A carefully written prompt can still leave a developer with invalid JSON, absent fields, types that vary between responses, or other departures from the intended schema. That symptom points to structured outputs on the Claude API, which make Claude's answer follow a specified schema. The same feature serves tasks whose result is data for code: pulling information out of text or images, assigning content to categories, producing structured reports, and shaping API responses.